**Claude Opus 4.7: lifecycle and model identifiers**

Claude Opus 4.7 came out on April 16, 2026. Its status today is "Active (legacy)". The model still serves requests, but it is no longer the current Opus model. That position belongs to Claude Opus 5.6, and Anthropic recommends that developers on Opus 4.7 consider migrating to it. Retirement of Opus 4.7 will happen no sooner than April 16, 2027, which is one year after release. That date is the earliest possible retirement and not a scheduled shutdown.

A model ID is the string that selects a model in a request, and for Claude Opus 4.7 it depends on the platform. Five platforms share the plain form `claude-opus-4-7`:

- Claude API
- Microsoft Foundry
- Claude Platform on AWS
- Claude Models on Google Cloud (Google managed)
- Claude Models on Google Cloud (Anthropic managed)

Amazon Bedrock is the exception, and it has two forms. On Amazon Bedrock the ID is `anthropic.claude-opus-4-7`. On Amazon Bedrock (bedrock-runtime) it is `global.anthropic.claude-opus-4-7`. Claude Platform on AWS has AWS in its name, yet it takes the unprefixed `claude-opus-4-7` and neither Bedrock form.

An application that runs Opus 4.7 across several clouds therefore needs at most three strings: the plain ID, the ID with the `anthropic.` prefix, and the ID with the `global.anthropic.` prefix.